A developer whose long-running tool has finally finished may want to introduce its output with a sentence like "The export is done" or with a screenshot. In a Claude Messages API request that uses async tools, neither can lead. The output travels in a late result, meaning a `tool_result` block for a call that was already answered as running, and no text or image may be placed ahead of that block. Breaking the order produces a 400 error containing `` `tool_result` blocks must come before other content ``.